John Albert, a business development rep at Anthropic, took over the company's sales inbox when he joined. In his August 7, 2026 article he said he spent around 5 hours per day manually responding to inbound prospects, often answering the same or similar product questions, while also managing his own book of business. A lot of that work is now set up as skills and scheduled tasks in Claude. Personalized customer emails arrive as drafts, which he reviews and customizes before sending.